The event `workflow_run.status_ended` closes out a workflow run in Claude Managed Agents (beta). It has two fields to read: `workflow_run_id`, which names the run that ended, and `result`, whose `type` says how it ended. In the C# and Go SDKs these are `WorkflowRunID`, `Result` and `Type`, while Java uses `workflowRunId` and PHP uses `workflowRunID` for the ID. Sessions receive the event on their stream when the agent has dynamic workflows turned on.